Tomasz, a grant writer, has a script that copies fresh spreadsheets into his project's folder every night. He assumes this keeps his older conversations safe from the cleanup that his IT team turned on. It doesn't.

In Claude Desktop on third-party (3P) 20.10192.0 or later, automatic deletion keeps a project's chats and tasks until nobody has used the project for the retention period. A change that another program makes to the project's files isn't use, and Code sessions don't count either.

Actions such as these do count:

- A message in one of the project's chats or tasks
- Opening one of them, or the project's page
- A change to the project's name, instructions, or folders
- A file that the user adds or removes in the app
- A run of one of the project's scheduled tasks

Tomasz can simply open the project's page within each period.